Claude is midway through a long answer in an embedded engineer's terminal. He has started speaking his follow-up, flubbed it, and wants to throw it away. He hesitates over the keyboard, because `Esc` can interrupt a response and two presses of `Ctrl+C` exit Claude Code.

Either key is safe for cancelling voice dictation in the Claude Code CLI. With no panel, question, or permission prompt open, the press stops the microphone, discards the transcript, and does nothing else. `Esc` doesn't interrupt Claude's response in that press. `Ctrl+C` doesn't clear the prompt, and it doesn't count as the first of the two presses that exit Claude Code.

The protection covers the press that cancels the dictation, so he needs to press the key only once. His prompt returns to what it held before recording started.